Head-office staff at a bookstore chain ask an assistant about budgets and about store sales. The developer dropped the background material into a folder in upload order, as `docs/file1.md` and `docs/file2.md`, and is about to share it without trying it.

This material belongs to an Agent Skill, a directory with a `SKILL.md` file plus references that Claude reads on demand. Two steps are worth taking first.

The first is to organize for discovery, structuring directories by domain or feature:

```text
reference/finance.md
reference/sales.md
```

These paths show which subject each file covers, which numbered files do not.

The second is to test the file access patterns. The developer sends real requests, such as a budget question and a sales question, and verifies that Claude can navigate the directory structure to the right file in each case.